**Some of our attendees speak Spanish. Can Claude redo my fillable PDF form for them, dropdown choices included?**

It can. Claude adapts an interactive PDF form for different audiences, and translation is one of the ways it does so. In the conversation where you built the form, send a follow-up such as:

```
Create a Spanish version of this registration form, translating all labels and dropdown options while keeping the same structure and design.
```

The prompt names both labels and dropdown options for translation and asks Claude to preserve the structure and design. Besides translating for global audiences, Claude can customize the form for different user groups or modify it for a specific event.